Up-to-date, verifiable responses with citations were what users gained when a large language model was connected to live web access in December 2022. Anthropic's customer story names You.com as the first to make that connection. You.com is the search company turned productivity engine that offers Claude among its models, and the story counts the live web link as one of its milestones.